To know which certificate authorities (CAs) belong on a Claude Enterprise MCP tunnel after a token leak, every install has to be covered, whether it is stopped or sits on a cluster or host alongside another. Docker Compose installs are queried from their own deployment directories, and Helm installs by their own names and cluster contexts. Added hosts rely on the first host's CA. The step that gathers this is printing each install's CA fingerprint.